A supervising partner receives a trademark memo from an associate who skipped setup and ran the check on default assumptions. He needs to tell at a glance that it was not tailored to the firm. The `/ip-legal:clearance` skill in the ip-legal plugin of Anthropic's claude-for-legal repository makes this visible. In provisional mode, entered when the user says "provisional," it tells Claude to tag the reviewer note and every finding block with `[PROVISIONAL]`. The output then closes with this appended text:

> "That was a generic run against default assumptions. Run `/ip-legal:cold-start-interview` to get output calibrated to YOUR practice — your playbook, your jurisdiction, your risk appetite. 2 minutes."

The cold-start interview writes the practice profile, so later runs use the firm's own settings instead of the generic defaults.